Claude can end up short of context when an application sends it only portions of a document. In a financial report, for instance, the pieces chosen for a question may leave out related details that appear elsewhere in the report, and those details never reach the prompt. Incomplete context in the retrieved chunks is one of the challenges of Retrieval Augmented Generation (RAG), the technique of passing Claude only the most relevant pieces.